**Why an SVN or Perforce worktree stays on disk after exiting Claude Code**

You exit a Claude Code worktree session, or Claude calls `ExitWorktree`, yet the directory your `WorktreeCreate` hook checked out with a non-git system remains. With only the creation hook configured, Claude Code handles the removal the way `git worktree remove --force` would. That deletes worktrees git knows about and leaves unrecognized ones untouched. This fallback applies because no `WorktreeRemove` hook exists; adding one gives you control over the cleanup.